**`order_by=updated_at`: compatible filters and its rate limit**

`order_by=updated_at` sorts the Claude Compliance API's remote session list (Claude Enterprise) by latest activity, and it restricts the rest of the query. Besides the `updated_at.*` bounds, `organization_ids[]` is the only filter it accepts. The dependency also runs the other way: `updated_at.*` filters function only under this ordering. Break either rule and the API responds with a 400. Requests that use this ordering are also subject to a rate limit of their own.